The renewal-tracker skill in Anthropic's commercial-legal plugin (claude-for-legal repository) places a gate before accepting or declining a renewal. Claude is told to read `## Who's using this` in this config file first:

```
~/.claude/plugins/config/claude-for-legal/commercial-legal/CLAUDE.md
```

If the Role recorded there is Non-lawyer, Claude is to ask whether the user has reviewed the step with an attorney. The skill's instruction is firm: "Do not proceed past this gate without an explicit yes."